A backend engineer inherits a project that relies on many free libraries written by strangers. He has no idea which are carefully looked after and which were abandoned, and checking each by hand would take weeks.

Anthropic recommends checking the security of open-source dependencies in "Preparing your security program for AI-accelerated offense," and points to OpenSSF Scorecard. The tool automatically scores every dependency on signals like branch protection, fuzzing coverage, signed releases and maintainer activity. It runs in CI (continuous integration) and helps identify unmaintained packages, so the engineer can add it to his pipeline and review the scores.

Anthropic gives two reasons for the check. Most software supply chains are mostly open source, and most open-source projects have no service-level agreement or commitment to maintain a high level of security.